Designs are made for different screen and print destinations, and an agent may need to look up the canvas format for each one. The CoDesign plugin in the Claude marketplace keeps a separate file per format, with entries that include `deck`, `poster`, `widescreen`, `youtube-thumbnail`, `yt-shorts`, `tiktok`, `x-post`, `linkedin-post`, `ig-story`, `ig-square` and `ig-post`. These files make up the skill called formats.